# MCP App widgets from local servers that users add in Claude Desktop on 3P

An MCP App is an interactive widget that an MCP server returns and that Claude Desktop renders in place of a plain-text tool result. In Claude Desktop on 3P, such a widget can come from a local MCP server that the user added personally, either under **Settings > Developer** or as an extension. These widgets do more than display content: they can call tools.

Two kinds of restriction can apply to a tool, and the widget is treated differently under each.

**The user's own choices.** A user can turn a tool off or set it to **Blocked** for Claude. In Claude Desktop 19.28495.1 or later, in a Code session on the device or in WSL, these choices don't stop the widget. It can call the tools of its own server with no approval prompt, and that includes a tool that the user turned off or blocked for Claude. Before version 19.28495.1, Claude Desktop refuses a widget's call to such a tool.

**The organization's blocks.** When the organization's settings block a tool, Claude Desktop refuses the widget's call to it. One way to block a tool is to list it in the `disabledBuiltinTools` key, written as `mcp__<server>__<tool>`.

An administrator who wants a tool out of a widget's reach therefore can't count on users to mark it **Blocked**, because on 19.28495.1 or later that setting leaves the widget free to call the tool in those Code sessions. The block has to come from the organization's settings.